**Incident note: a laptop restart in the middle of a hill-climb**

*What happened.* A developer was improving a Claude-powered ticket classifier with `/claude-api hillclimb`, which repeats a cycle of eval run, failure analysis and code change. The machine restarted after round 2, and the chat session was gone.

*Why little was lost.* A hill-climb can stretch over many rounds and several sessions, so it holds its state on disk, both to outlast interruptions and to leave a history the owner can inspect. This run used the default tree at `.claude/hillclimb/<flow>/`. Its top level has three files, `_state.json`, `metrics.md` and `narrative.md`. Beside them sit the folders `trajectory/` and `baseline/`, plus a numbered folder for each round: `v1/`, `v2/` and onward.

*How the developer recovered context.*

- `narrative.md` came first. The model writes this running executive summary, replaces it after each round and produces a final version when the loop ends, so it reflected round 2.
- `v2/change.md` held the analyzer's account of what round 2 altered and the reason for it.
- `v2/change.patch` held the real diff that went into the codebase that round.
- `_state.json` showed the loop's position:

```json
{ "current_round": 2,
  "best": {"round": 1, "test_score": 0.70},
  "train_ids": ["case_01", "case_02"], "test_ids": ["case_09"] }
```

*A point of confusion.* The developer had to check what `"round": 1` referred to. `best.round` counts from 0, and 0 denotes the baseline, so 1 pointed to the first round of changes. The file had no `metrics` or `perf_fields`, which was acceptable: only the split ids, `train_ids` and `test_ids`, are required, and those two optional keys exist to override what the report infers from the data.